**Q: I've run Apollo.io outreach for years and watch my credit balance closely. Which parts of the Apollo plugin for Claude spend credits, and how many?**

Some operations in the Apollo plugin for Claude Code and Cowork consume Apollo credits. People enrichment costs 1 credit per person, and all three skills use it: `/apollo:enrich-lead`, `/apollo:prospect` and `/apollo:sequence-load`. Bulk enrichment, which `/apollo:prospect` and `/apollo:sequence-load` perform, consumes 1 credit per person in the batch, so the cost grows with the number of people in that batch.

According to the plugin's README, the plugin will always warn you before consuming credits.